Before a lab meeting, Omar wants a second check on the statistics Claude ran on his cell-count data. He works with Claude Science (beta), Claude's scientific research tools, in Cowork on his own computer, because his organization has zero data retention for Claude Code.

The Reviewer is the Claude Science feature that has Claude check its work after running code. To use it in Cowork, Omar needs the Claude desktop app, version 19.56994.0 or later, and he must start a new Cowork task. After Claude has used Claude Science in that task, he selects **Review** in the task's side panel.

He has to select it himself, since auto-review doesn't run in Cowork. Interactive viewers, which let researchers explore cell types, gene expression, and proteins, do work in Cowork.